`hosts` reports a Claude Tag domain entry's hosts, as they are after the change, in the Activity Feed events `ccr_agent_proxy_rule_created` and `ccr_agent_proxy_rule_updated`. Two conditions limit it. A long list can be cut, in which case `hosts_truncated` is `true`. And if the organization uses a customer-managed encryption key, or couldn't be checked for one, `hosts` is empty whatever the change was, though the event keeps its IDs. The Claude Tag API is in beta, with availability limited to Claude Enterprise organizations.